**`/tasks` in Claude Code**

`/tasks` lets you view and manage the background work in the current Claude Code session. The list includes subagents, the helpers to which Claude delegates side tasks, even after they have finished. The command is also available under the name `/bashes`. Claude Code runs `/tasks` immediately when you send it during a response, without interrupting that response.

```
/tasks
/bashes
```